A data analyst asks Claude Code to rename a column reference in a Python script. The name `total_amt` shows up in four places, and she wants to know how Claude decides which one to change.

Claude Code's Edit tool replaces an `old_string` with a `new_string`, and two checks govern the `old_string`. First, it must be in the file exactly as written; one extra space or a different indent is enough for the match to fail. Second, it must occur exactly once.

Since `total_amt` occurs four times, Claude has two options. To change a single occurrence, it supplies a longer `old_string` with enough surrounding text to identify just that spot. To change all four, it sets:

```
replace_all: true
```